**Q: How can I tell if my Claude Ultra account has been verified?**

Go to Settings > Usage and look for a bar labeled Current session. If you don't see a Current session bar, your Claude Ultra account is verified. The absence of the bar is the signal, which can feel backwards if you were expecting a badge or a confirmation. Verification matters because verified Ultra accounts don't have a five-hour limit, while an account that isn't verified yet is under a temporary limit. Anthropic verifies accounts and removes that temporary limit automatically, so the Usage page is only a place to check your status.